An agency's ATO process is supported by documentation that Anthropic supplies to security teams, who also receive audit logs that are tamper-evident. Both come with Claude for Government Desktop, the application for public sector teams that is delivered through a FedRAMP High authorized environment. Anthropic described them on July 7, 2026, alongside the public beta of Claude Code and Claude Cowork in that application.